A research librarian wants AI help summarizing journal articles and has sketched a plan with several agents before testing anything. Anthropic's article "Common workflow patterns for AI agents—and when to use them" (March 5, 2026) recommends a different first step. Before choosing a workflow pattern, meaning a structure such as sequential, parallel or evaluator-optimizer that organizes how agents carry out a task, try the task as a single agent call. If that call meets the quality bar, the work is done and no workflow is needed. If it doesn't, identify where it falls short, because that shortfall indicates which pattern to reach for. The librarian should run some articles through one agent call, compare the summaries with the standard required, and note the specific weakness before adding any structure.